**`plugin_ids` values in an Update Bundle Plugins request**

`plugin_ids` is the only field allowed in the body of Update Bundle Plugins, and any other field returns `400`. In the Claude Tag API (beta, Claude Enterprise only), a list of IDs replaces the Bundle's plugins with repeats ignored. An empty list or `null` clears them, and omitting the field changes nothing. This body clears the list:

```json
{"plugin_ids": []}
```

The empty list is written `[]string{}` in Go, `List.of()` in Java and `--plugin-id '[]'` in the CLI.